`sandbox_egress_restricted` is an error code that the Claude API's Delete Invite endpoint, `DELETE /v1/organizations/invites/{invite_id}`, can return. It comes with HTTP status 403. The code is located in the response body as the value of `error.details.error_code`, so error handling that looks for it reads that nested field. The API's general HTTP errors remain possible on this endpoint as well.